**We had write failures on our customer-owned storage bucket but no webhook from Anthropic. How can that happen?**

Timing explains two such cases for organization webhooks (beta, Claude API).

A short failure can fall between Anthropic's daily checks. When writes break and resume before the next check, you may get neither `external_storage.failed` nor `external_storage.recovered`, and the bucket's `status.healthy` field in the Admin API doesn't change.

A late subscription is the other case. If the bucket was already failing when you added the storage events to your endpoint, `external_storage.failed` may not reach you. Here `status.healthy` does read `false`, so fetching the bucket reveals the problem, unlike in the first case.